The Zoom plugin's Rivet SDK runbook, kept in `anthropics/knowledge-work-plugins`, has a step called "Confirm Event/State Handling" for apps built on `@zoom/rivet`. One of its instructions is to match event names exactly, and it gives these as examples:

```
bot_notification
interactive_message_fields_editable
```

Another instruction in the same step is to keep each module's webhook endpoints aligned with the Marketplace subscription settings.